**Pre-release checklist for a RAG service that sends `search_result` blocks to Claude**

Use this list before shipping a retrieval-augmented generation (RAG) service on the Claude Messages API. A `search_result` block passes your retrieved text to the model, for example `claude-opus-5-6`, with a `source` and `title` that appear in citations.

1. **Sources are clear and permanent.** Each citation carries the `source` value you supplied, so pick URLs that will keep pointing to the same content, and use one source format everywhere in the application.

2. **Titles describe the content.** A title like "Pricing Plans" should head pricing text. Confirm that titles match what follows them and that formatting is consistent from result to result.

3. **Long passages are divided.** Split lengthy text into logical `text` blocks within the `content` array. Smaller blocks give Claude finer citation boundaries, whereas a single large block is returned in full by every citation.

4. **Every result agrees on citations.** Inspect a full request, including results from earlier turns that you resend. All search results must have citations enabled, or all must have them disabled. A request with differing settings fails with an error.

5. **No search results appear under the assistant role.** If the service rebuilds conversation history, check that these blocks land only in user messages, either directly or inside a tool result. Assistant messages containing them are rejected.

6. **The empty path has been exercised.** Force your custom search tool to fail and to match nothing. In both cases it should hand back a plain text block stating the outcome and raise no error:

```json
{ "type": "text", "text": "No results found." }
```

Given that block, `claude-opus-5-6` can tell the user that the search came up empty and carry on with the conversation.